**`onCanvasSnapshotTaken` and `onCanvasSnapshotIncompatible`**

`onCanvasSnapshotTaken` and `onCanvasSnapshotIncompatible` are the two canvas snapshot callbacks of `IZoomVideoSDKDelegate` in the Zoom Video SDK for Windows. `onCanvasSnapshotTaken` is called when a canvas snapshot is taken successfully, and it receives an `IZoomVideoSDKUser*` plus a `bool isShare`. `onCanvasSnapshotIncompatible` is called when a snapshot cannot be taken due to compatibility, and it receives only the user pointer.

```cpp
void onCanvasSnapshotTaken(IZoomVideoSDKUser* pUser, bool isShare) override {
    // Called when canvas snapshot is taken successfully
}

void onCanvasSnapshotIncompatible(IZoomVideoSDKUser* pUser) override {
    // Called when snapshot cannot be taken due to compatibility
}
```